**Q: IBKR integration for Claude: which tools does it expose, and how many?**

Ten. The Interactive Brokers (IBKR) listing in the Claude marketplace names these tools:

```
get_account_balances
get_account_positions
get_account_summary
get_order_instructions
get_orders
get_portfolio_allocation
get_price_history
get_price_snapshot
get_trades
search_contracts
```

Nine of the names begin with `get_`, and `search_contracts` is the exception. Three share the `get_account_` prefix (balances, positions and summary), and two share `get_price_` (history and snapshot). The remaining four are `get_order_instructions`, `get_orders`, `get_portfolio_allocation` and `get_trades`. According to the listing, after connecting your Interactive Brokers account you work with Claude in natural language, asking about things such as balances, positions, open orders and quotes.